**`expires_in`: always present, and never paired with a refresh token**

`expires_in` belongs in every successful token response that an authorization server sends for a workload authorization grant, the short-lived JWT that identifies a Claude Managed Agents agent (beta, available by request). Anthropic uses the field to renew the access token before it expires. The same response leaves out a refresh token: renewal happens when Anthropic signs a fresh grant. The two rules together give a response shaped like this:

```json
{
  "access_token": "eyJhbGciOiJSUzI1NiIs...",
  "token_type": "Bearer",
  "expires_in": 300,
  "scope": "tickets:read"
}
```